**`.last_review_session` and the session transcript**

`.last_review_session` is the session file of `scheduled_review.py`, the Python Claude Agent SDK repository reviewer from a Claude Cookbook recipe published August 26, 2026. The script keeps it beside itself in its service directory. It is one of two local files that must survive between cycles for the reviewer to resume its previous session. The other is the session transcript, which the SDK writes under `~/.claude/projects/`. When the `CLAUDE_CONFIG_DIR` variable is set, the transcript goes under the `projects/` directory in that location instead.